A parser that assumes every structured outputs response or strict tool call finishes normally has a gap once it targets the current Opus or Sonnet on the Claude API. With Claude Opus 5.6 and Claude Sonnet 5.6, such a response can end in another way, and the application needs a branch for that case. The response stops with `schema_enforcement_failed`.